**My plugin.json says `"version": "latest"`, but the Claude Plugins API returns `manifest_version: null`. Another plugin lost the "v" from its version. Is this a bug?**

Both results are expected. On a `PluginVersion` object, such as the one returned by Create Plugin Version for Claude Enterprise organizations, `manifest_version` is the manifest's `version` normalized for display.

One leading `v` or `V` is dropped first. The remainder is returned only if it meets all three conditions: it's 1 to 64 characters long, it starts with a digit, and it uses only ASCII letters, digits, `.`, `+` and `-`. Anything else gives null.

So `"v1.4.0"` comes back as `"1.4.0"`, while `"latest"` doesn't start with a digit and comes back as null.